A procurement analyst at a software company has two requests on his desk. The help desk wants an automated assistant for incoming customer questions, and the engineering team wants one for programming work. He wonders whether any vendor claims to cover both jobs with one model. Anthropic makes that claim on its AI agents solutions page, where it calls Claude the "Leading model for AI agents." The supporting sentence reads: "Claude is more advanced than other AI agents in AI agent scenarios from customer support to coding." The two ends of that range, customer support and coding, are the analyst's two requests. In his comparison notes he records the statement as Anthropic's own claim about Claude, and he notes that the sentence names no specific Claude model version.